# Design note: choosing compatible launch options for Claude Code

A team that standardizes how it starts the Claude Code CLI has to account for options that exclude or weaken each other. This note records four such interactions.

## Restricted mode and bypassed permissions

Restricted mode, entered with `--restricted`, does not support the permission mode `bypassPermissions`. Asking for both gives `Error: bypassPermissions not supported in restricted mode`. A restricted session also cannot be the starting point for a cloud session, and an attempt returns `Cloud sessions cannot be created from a --restricted session`. A launcher profile built on `--restricted` should therefore offer neither option.

## Bypassed permissions and plan mode

This pair is allowed, but it changes behavior. If a session began with bypass permissions, plan mode does not ask before most edits or commands. Claude Code flags the situation with `Session was started with bypass permissions, so plan mode won't ask before most edits or commands`. A workflow that counts on plan mode to prompt for approval should not start its sessions with bypass permissions.

## `--bg` and `--print`

These two flags are mutually exclusive, and the error is `--bg and --print conflict`. A launcher that assembles arguments from user input should also keep `--bg` unambiguous. When Claude Code can't decide whether the token is a flag or text, it starts nothing and says `Couldn't tell whether --bg is a flag or text here, so nothing was started`.

## Inline or file for the subagent prompt

Pick `--append-subagent-system-prompt` or `--append-subagent-system-prompt-file` per invocation, never both. The rejection reads `Error: Cannot use both --append-subagent-system-prompt and --append-subagent-system-prompt-file. Please use only one.`